The supported-model list for server-side fallback, the Claude Platform beta in which the API retries a refused request on another model within the same call, has ten entries:

- Mythos: `claude-mythos-5-1`, `claude-mythos-5-2`
- Fable: `claude-fable-5`, `claude-fable-5-1`, `claude-fable-5-2`
- Sonnet: `claude-sonnet-5-5`, `claude-sonnet-5-6`
- Opus: `claude-opus-5`, `claude-opus-5-5`, `claude-opus-5-6`

The beta header is `server-side-fallback-2026-07-01`.